**Never touched this API before. I searched for a "custom roles" path under `/v1/organizations/` for Claude Enterprise and found nothing. What is it called, and what do I get back?**

The path segment is `rbac_roles`. `GET /v1/organizations/rbac_roles` lists your organization's custom roles, and `GET /v1/organizations/rbac_roles/{rbac_role_id}` returns one by ID. Each needs an Enterprise Admin API key with `read:members`. In the Python SDK:

```python
client = anthropic.Anthropic()

for role in client.beta.organization.rbac_roles.list(limit=20):
    print(f"{role.id}: {role.display_name}")

role = client.beta.organization.rbac_roles.retrieve("rbac_role_01CdEfGhIjKlMnOpQrStUv")
print(role.display_name)
```

A listed role is an object of type `rbac_role` carrying `id`, `display_name`, `created_at` and `updated_at`. These endpoints exist only for Claude Enterprise (claude.ai) organizations, not for Claude Console ones.